A game studio's build agent receives a response that calls the slow `build_level` tool and also holds a `server_tool_use` block without a result. Its `stop_reason` is `tool_use`. Meanwhile, an earlier test run has just finished, and the developer is unsure how many messages to send.

One is enough. With async tools on the Claude Messages API, when a response has an unfinished `server_tool_use` or `mcp_tool_use` call and stops with `tool_use`, the application answers its `tool_use` blocks in one `user` message as usual. A call's first result can have `status: "running"`, and late results (the later outcomes of earlier async calls) can share the message:

```json
{
  "role": "user",
  "content": [
    { "type": "tool_result", "tool_use_id": "toolu_02", "status": "running", "content": "Build started" },
    { "type": "tool_result", "tool_use_id": "toolu_01", "content": "Tests: 40 passed" }
  ]
}
```

The API runs the unfinished server tool call when this request arrives.